A Claude Code self-hosted runner pod on Kubernetes, set up for the self-hosted Agent Proxy (public beta), won't start if your cloud's metadata control leaves `169.254.169.254` answering, because its startup check requires that connection to fail and gives up after 60 seconds. Dropping the test is allowed, but not as the first step. Begin by confirming that the address returns no credentials or token and that the node's user data holds no secret. Once both are confirmed, delete this condition from the `wait-for-egress-rule` init container:

```bash
! connects 169.254.169.254 80
```